# Decision Guide: Small Choices in the cowork-plugin-customizer Skill

The cowork-plugin-customizer skill, part of Anthropic's knowledge-work-plugins repository, instructs Claude on tailoring a plugin to an organization. Several of its rules settle narrow decisions that come up during the work.

**Should a question offer `None` or `Other`?**
No. Questions to the user go through the AskUserQuestion tool, which always includes a Skip button and a free-text box for custom answers. Since those cases are covered, the skill says to leave both options out.

**Which file receives the MCP configuration?**
Check `plugin.json`. If it specifies a custom location, update the file there. Otherwise the config file is `.mcp.json` at the root of the plugin.

**Where should the `.plugin` archive be written?**
Always in `/tmp/` first, followed by a copy to the outputs folder. The skill warns that a direct write to the outputs folder may hit permission failures and leave temporary files behind.

**Should the summary end with a note about connecting more sources?**
That depends on two conditions, and both must hold. Phase 1, which searches knowledge MCPs (the company's chat, document and email connections), must have had none available, and the user must have answered at least one question manually. In that case the skill has Claude close by saying that connecting sources like Slack or Microsoft Teams would let it find answers automatically the next time the user customizes a plugin.